**I left `audience` off my Claude API federation rule for Kubernetes. Only pods where I added the Anthropic token volume have a usable token anyway, right?**

That assumption is wrong. Every pod in the cluster already has a projected token with the cluster's default audience. A Workload Identity Federation rule, which decides the tokens that can be exchanged for an Anthropic access token, matches those default-audience tokens as well when it has no `audience` matcher. Combined with a `subject_prefix` of `system:serviceaccount:*`, which covers all service accounts, the token that each pod already holds would satisfy the rule. Add `audience` to the rule's `match` block, for example `https://api.anthropic.com`, and use that same value in the pod's `serviceAccountToken` projection.